# How to print Claude's progress updates with the Python SDK

Progress updates are the short notes Claude leaves between tool calls for whoever is watching. Three steps make them visible on the Messages API: set `display` to `"updates"`, send the beta, and show each thinking block that has text. The display setting is in beta.

**Step 1: make the request.** Use the beta namespace, `client.beta.messages.create`. A line in the system prompt asks for a note ahead of every call.

```python
client = anthropic.Anthropic()

response = client.beta.messages.create(
    model="claude-opus-5-5",
    max_tokens=16000,
    thinking={"type": "adaptive", "display": "updates"},
    betas=["thinking-display-updates-2026-08-18"],
    system="Before each tool call, say what you found and what comes next.",
    tools=[
        {
            "name": "read_file",
            "description": "Read a file in the repository.",
            "input_schema": {
                "type": "object",
                "properties": {"path": {"type": "string"}},
                "required": ["path"],
            },
        }
    ],
    messages=[
        {"role": "user", "content": "Logins fail after an hour. Find out why."}
    ],
)
```

**Step 2: walk the content blocks.**

```python
for block in response.content:
    match block.type:
        case "thinking" if block.thinking:
            print(f"Update: {block.thinking}")
        case "tool_use":
            print(f"Tool call: {block.name}")
        case "text":
            print(block.text)
```

The guard `if block.thinking` matters because reasoning blocks come back empty under this setting, and there is nothing in them to print.

**Step 3: don't depend on an update every time.** On Claude Opus 5.5, as on the other supported models, Claude can omit the update, or it can put a short remark in a text block. The loop above copes with both: a missing update prints nothing extra, and the `"text"` branch catches a remark.